An archive folder that is no longer useful can be cleared out along with all of its files and subfolders:

```json
{
  "command": "delete",
  "path": "/memories/archive"
}
```

Under the Claude API memory tool, your application does the removal and is advised to reply `Successfully deleted /memories/archive`, or `Error: The path /memories/archive does not exist` if nothing is there. The same request pointed at `/memories`, the root of memory storage, should be turned down, since Claude's tool description rules out removing it. Single files are removed with the same `delete` command.